A developer at a boutique advisory firm is automating valuation workbooks and worries that dozens of grid formulas are too much to generate, so she considers leaving that part for the analysts.

The dcf-model skill in Anthropic's financial-services repository tells Claude to reject this reasoning, quoting it: "Writing 75+ formulas feels complex, so I'll leave a note for the user to complete it manually." The 75 sensitivity formulas (three tables of 25 cells) are a required part of the discounted cash flow (DCF) deliverable. They are straightforward with a Python openpyxl loop, because each follows one pattern with the row and column values substituted. The skill's pseudocode:

```python
for row_idx, wacc_value in enumerate(wacc_range):
    for col_idx, term_growth_value in enumerate(term_growth_range):
        formula = f"=<DCF recalc using {wacc_value} and {term_growth_value}>"
        ws.cell(row=start_row+row_idx, column=start_col+col_idx).value = formula
```

Here WACC means the weighted average cost of capital.